**`ca.key` after setup with "Your own CA"**

`ca.key` is the key of the CA that you supply to a Claude Enterprise MCP tunnel under the "Your own CA" option. After setup on Docker Compose, each copy is handled differently. For a new CA, move the file from the directory where you created it to your secrets manager. For a reused CA, delete your working copy. The copy in `data/own-ca` stays in both cases, because the setup component reads it.